Authors of local Model Context Protocol (MCP) servers can resolve file paths without relying on whichever working directory the process happens to have. When Claude Code spawns a stdio server, it places a variable in that server's environment for the server code to read. The variable is `CLAUDE_PROJECT_DIR`. A Python server reads it as `os.environ["CLAUDE_PROJECT_DIR"]`, and a Node server reads it as `process.env.CLAUDE_PROJECT_DIR`. It exists in the server's environment, not in Claude Code's own.